`distinct_user_count` in the response of `GET /v1/organizations/analytics/projects` (the Claude API's beta Get Project Usage endpoint, Claude Enterprise, `read:analytics` scope) is the number of distinct users active in a project. A user is active if they sent a message, or if a session or routine they started made a request to Claude. Failed or cancelled requests count only when their list price is above zero. In date-range mode the value is recomputed as an exact distinct count over the window and is never a sum of daily values.